# Post-incident review: an error handler that crashed on a thread 400

**System.** A Python support bot calls the Messages API with Message Threads (beta header `message-threads-2026-08-12`), in which the `thread` field keeps the conversation on the server and each continue request sends only new messages.

**What happened.** A refactor began sending `"system": null` on continue requests. A continue request must leave out `system` and `tools`, even as `null`, so the API answered with a 400. The handler then failed on this line, where `body` is the parsed error response:

```python
code = body["error"]["details"]["error_code"]
```

**Root cause.** The handler assumed that every thread 400 has an `error_code`. Several don't: a continue request carrying `system` or `tools` gets none, and neither does one that lacks `previous_message_id`.

**Fix.**

```python
details = body.get("error", {}).get("details") or {}
code = details.get("error_code")       # may be None
feature = details.get("unsupported")   # may be None
```

**Related gaps found in review.**

1. `error.details.unsupported` was also read as mandatory. On `thread_unsupported_request` it names the offending feature only when it is present. The bot now removes a feature that it recognizes, and for an unfamiliar value it sends the request without `thread`.
2. `thread_fingerprint_mismatch` was being retried unchanged. That 400 is cleared by keeping the thread's fixed fields the same on every request, or by starting a new thread.
3. The usage dashboard charged tokens to rejected calls. Requests refused with `thread_not_found`, `thread_fingerprint_mismatch`, `thread_already_continued`, `thread_continue_in_flight` or `thread_unsupported_request` never reach the model, use no tokens and leave the thread unchanged, so the dashboard now records zero for them.